"Who has actually used this?" asks a skeptical board member at a publishing company, after the chief information officer proposes following a vendor's method for rolling out AI across the business. He wants to know whether the method came from real companies.

The method in question comes from Anthropic's Enterprise AI Transformation Guide. In it, Anthropic says it developed a three-step approach to driving enterprise AI transformation at scale while working alongside industry leaders like Cox Automotive, Thomson Reuters and NBIM. Anthropic describes the approach as "proven"; that word is the company's own assessment.

The chief information officer can therefore name those three organizations as examples of the ones Anthropic says it worked with, and explain that the approach consists of laying the foundation, launching a pilot, and scaling impact.